**Celigo and integrator.io in the Claude Marketplace**

Among the partner listings in the Claude marketplace on claude.com is a connector from Celigo. Its stated purpose is short: "Build and manage automations across hundreds of apps." Users add it through the "Add to Claude" link on the listing page.

The product behind the connector is integrator.io. Celigo calls integrator.io an intelligent automation platform and says it is built for limitless scale and for mission-critical use cases. The company places those use cases on a range that runs from deterministic at one end to fully agentic at the other. These descriptions are Celigo's own account of its product.

Celigo also explains what the connector is meant to do for agents. By the company's account, the connector exposes Celigo's connectivity and its composite services, which are backed by hundreds of connectors. The aim Celigo gives for this is that agents receive real business context for the problems they solve. The word "connector" therefore appears at two levels: there is the one Celigo connector that a user adds to Claude, and there are the hundreds of connectors that back Celigo's services.

For the person using Claude, Celigo describes the way of working as natural language commands. Users build and manage automations across their business applications by stating what they want in ordinary language, and Celigo says this happens without compromising on security or governance.